Traffic from a ski-resort booking assistant reaches Claude on Amazon Bedrock in two AWS regions, from two accounts. An operations engineer estimating the work for a no-retention offer assumes that every task repeats per region and per account.

The setup for zero data retention (ZDR) for end customers has two different scopes. Requesting access to AWS's trusted access program happens once for each AWS account, not in every region. Checking the models and setting the retention mode to `none`, which makes Bedrock block any model that would store requests or responses, happens in each AWS region that you use, and only in accounts that have ZDR.

If one of the two accounts gets ZDR, the engineer files one access request and does the model check and mode change in both regions of that account. An account or project that serves Claude Fable keeps its mode; contact the Anthropic account team.